**Tracing a Claude Code tool call back to its API response**

When a telemetry query needs to connect a finished tool call with the API events of the response that asked for it, Claude Code supplies a join key on the tool's OpenTelemetry event. The key points to the response holding the call itself or, for Code Mode, the response holding the code that made it. Expect gaps: nothing is recorded if that response lacked a request ID, or if neither the call nor its code came from an API response. This key is the `request_id` attribute of `claude_code.tool_result`, and it needs Claude Code v2.1.310 or later.